A retail group has several brands, each with its own organization under one parent. While its Centralized Management setup is underway, Yuki keeps a spreadsheet of which brand each proposed administrator came through, filled in from hallway conversations.

The Claude Compliance API can supply that column. In the feed at `GET /v1/compliance/activities`, activities of type `parent_organization_centralized_management_setup_updated` record changes to the setup. When `action` is `nominee_added`, the field `nominated_via_organization_uuid` gives the UUID of the organization that the administrator was proposed through.

An older field, `nominated_via_organization_id` (for example "org_01HX..."), holds the same organization but is deprecated, so Yuki should use the UUID field instead. The UUID field is not set on events recorded before it existed. For those early events she checks the deprecated field, which is itself optional and may be null.